**Postmortem exercise: a Managed Agents session left waiting on an MCP call (PHP)**

This illustrative incident concerns a nightly PHP script that drives a beta Claude Managed Agents session with nobody watching.

*Symptom.* The script exited cleanly, yet the task was unfinished. The last events it saw were an `agent.mcp_tool_use` with `evaluatedPermission` set to `ask` and a `session.status_idle`.

*Faulty logic.*

```php
$paused = $event->type === 'agent.tool_use' && $event->evaluatedPermission === 'ask';
$done = $event->type === 'session.status_idle';
```

*First cause.* The pause test recognized only built-in tools, which arrive as `agent.tool_use` with the tool name in `$event->name`. Calls to MCP tools come as `agent.mcp_tool_use`, and they can be held for approval too.

*Second cause.* Every idle event was treated as completion. This one had the stop reason type `requires_action`, which means the session was waiting for the client's confirmation. The loop should have kept reading.

*Mistaken assumption.* The team expected pauses only under the `always_ask` permission policy. An `ask` also results from the `auto` policy whenever it makes no determination for a given call, so a script using `auto` still needs an answer path.

*Corrected logic.*

```php
$paused = in_array($event->type, ['agent.tool_use', 'agent.mcp_tool_use'], true)
    && $event->evaluatedPermission === 'ask';
$done = $event->type === 'session.status_terminated'
    || ($event->type === 'session.status_idle' && $event->stopReason->type !== 'requires_action');
```

*Who decides.* The allow-or-deny choice belongs to the developer's code, which may consult a person or apply its own rule. A proposal to allow everything so that the job always finishes was rejected. Because this run is unattended, each paused call is answered with `deny`.